**Q: Can I advance the Claude tool loop manually in Go, one turn per call? And how do I know it's finished?**

Yes, `NextMessage()` does that. It belongs to `BetaToolRunner`, the Anthropic Go SDK's beta helper that runs the conversation between Claude and your tools, and it gives you more control by advancing one turn at a time. Each call takes a context and returns a message and an error. The end of the conversation is signaled by a `nil` message, at which point you break out of the loop:

```go
for {
	message, err := runner.NextMessage(ctx)
	if err != nil {
		log.Fatal(err)
	}
	if message == nil {
		break // Conversation complete
	}
	// Process the message...
}
```

The `runner` here comes from `client.Beta.Messages.NewToolRunner`.